**Opsin for Claude Enterprise**

Opsin provides AI risk and agent governance for Claude Enterprise through its integration with the Claude Compliance API, the Anthropic API that lets security platforms monitor Claude activity. The integration surfaces data oversharing, risky user behavior, and agent sprawl within 24 hours. It relies on a context graph that connects identity, data, and model, which supports root-cause remediation. An Opsin setup guide is available for connecting it.